Order matters when wiring up Claude Managed Agents in TypeScript. A session refers to an agent created beforehand, either by bare ID (`agent: agent.id`) or by an object giving type, ID and version, as below:

```typescript
const session = await client.beta.sessions.create({
  agent: { type: "agent", id: agent.id, version: agent.version },
  environment_id: environment.id,
  async_tools: { type: "enabled" },
});
```

The `agent` variable here has to come from somewhere, and a session requires that its agent exist already. The flow therefore always begins with `client.beta.agents.create()`.